An internal quoting tool at a printing company uploads customer artwork through the Files API. Its developer assumed that the company's upload-screening server would vet those files, since it already vets what colleagues attach in Claude chats. He can't find matching requests.

The server is fed by file checks, a Claude Enterprise beta (not available to every organization) aimed at chats and projects on claude.ai. Other products and screens aren't checked, or aren't always checked:

* the Files API
* Claude Code and Cowork
* cloud sessions, including a chat that continues as one
* the new version of projects
* Claude Tag
* Claude in Chrome

He can't depend on file checks for the quoting tool. If the artwork must meet the same rules, the tool should apply them in its own code before uploading.